Three groups of metrics come out of the Claude Code Analytics API, an Admin API endpoint for daily Claude Code data:

- **Productivity:** sessions, lines of code added, lines of code removed, and the commits and pull requests created using Claude Code.
- **Tool usage:** acceptance and rejection rates for the Edit, MultiEdit, Write and NotebookEdit tools.
- **Cost:** token usage and estimated costs, split by Claude model.

The cost figures are estimates.